**Missing entity versus missing permission in MCP event requests**

When a principal's access has been revoked, or it was never allowed to use a particular event with particular arguments, a server implementing the Model Context Protocol Events extension proposal (SEP-3415, created 2026-10-05) returns code `-32024`, `Forbidden`. A request that names an event the server does not know, or an `events/unsubscribe` whose key matches no subscription, gets `-32023`, `NotFound`. For that second error the method already suggests what is missing, and the server can optionally set `data.kind` to `"event"` or `"subscription"`.